An operations manager at a digital asset firm asks Claude Code for today's ledger-versus-chain mismatches and wonders what form the answer will take: something embedded in the conversation or a separate file.

It will be a file. The tres-recon-gaps skill in the TRES Finance plugin instructs Claude to always generate a standalone `.html` dashboard as the primary output and not to fall back to an inline widget. For the look and behavior, Claude reads `references/html-template-notes.md`, which holds the full visual spec: fonts, colors, layout, column widths, modal behavior and API call mechanism.

After the dashboard has been generated, Claude presents it to the user with `present_files`. The manager then works from that HTML file to review the reconciliation gaps.